**The comparison step in Claude Desktop's on-device policy check**

Claude Desktop's on-device policy check (version 5.1231.0 or later) has a second step that runs when Claude Code answers that it doesn't apply the managed policy values Claude Desktop sent. Claude Desktop then compares the organization's policy with the Claude Code managed settings that are in effect instead. If those settings contain every limit from the policy, Claude Desktop reports nothing: it shows no message, writes no warning, and sends no event.